When your phone shows **Not available in this app** or **Not available in a mobile browser** as you try to use Claude Code, the person to contact is an Owner. The question for them is whether the organization has restricted access to the Claude mobile apps. If there is no such message and the Claude app for iOS or Android simply lacks a Code tab, the possible cause is a subscription plan or organization that doesn't include these Claude Code features.